**Excel froze mid-request and then Claude for M365 said it timed out. That means the step was cancelled and I can just retry, yes?**

No, the step can still be running in Office. A timeout ends Claude's wait, but it doesn't end the work that Office already started. After Claude for M365 reports a timeout, wait until Office responds again, save your file, and then ask for a smaller step instead of repeating the same large one.

If Office stops responding earlier, while Claude is still waiting on a step and no timeout has appeared, simply wait. Do not click repeatedly. Office runs one step at a time, and other actions can stall while it is busy.